`claude-sonnet-5-5` with thinking off is the final fallback when Claude Sonnet 5.6 is too slow. Choose it only if `low` effort and prompting the model to think less both fail to deliver enough speed. Claude Sonnet 5.5 turns thinking off with the type `"between_tools"` instead of `"disabled"`, as in this Python Messages API call:

```python
client.messages.create(
    model="claude-sonnet-5-5",
    max_tokens=4096,
    thinking={"type": "between_tools"},
    messages=[{"role": "user", "content": "..."}],
)
```